`my_agent.py` is the script a participant runs in the Agent Battle workshop from anthropics/cwc-workshops, and it has two modes:

```bash
python3 my_agent.py
python3 my_agent.py --eval
```

The plain form starts a run that lasts 5 minutes and posts to the leaderboard. Only the best run counts, so participants can iterate freely. Adding `--eval` produces a scorecard in roughly 30–60 seconds without starting a run.